Profiling is the opening step of latency optimization for a Claude API application. It consists of reading the code that calls the API, along with any timing logs, to establish what people wait for and where the time goes. From that picture come the two or three changes that fit the workload, each described with what it risks and what measuring it would take. When `/claude-api latency-optimize` is typed with nothing after it, the workflow does this reading first and does not open with questions.